**Briefing: the Snowflake Cortex Code plugin**

Snowflake Cortex Code is a plugin listed in the Claude plugin marketplace on claude.com, at https://claude.com/marketplace/plugins/snowflake-cortex-code. It connects two tools, Claude Code and Cortex Code. According to its marketplace listing, the plugin's job is to "Automatically route Snowflake prompts from Claude Code to Cortex Code for execution."

*What routing means here.* A person works in Claude Code and writes a prompt. When that prompt is a Snowflake prompt, the plugin passes it to Cortex Code, and Cortex Code executes it. The listing describes this handoff as automatic, and it applies to Snowflake prompts specifically.

*What the plugin contains.* The listing names two kinds of component:

- Slash commands are commands that a user types with a leading slash. The plugin's slash commands cover code review and task delegation.
- Skills are the second component type. The plugin has skills for three things: routing, run, and setup.

*Listing details.* The marketplace page offers a link to view the plugin's source code. It showed 1,784 installs when this briefing's details were recorded, a count that can change over time.